# Team memo: platform packages and clients in the Claude `2026-10-21` upgrade

**To:** owners of our TypeScript, C# and Ruby services

We are moving to the Claude SDK versions that use API version `2026-10-21`. Each group below has a few items that involve the companion packages or platform clients, such as those for Bedrock and Vertex.

**Everyone.** From the first `2026-10-21` versions onward, the SDKs and the `ant` CLI carry the Apache License, Version 2.0. Versions we have not upgraded remain MIT-licensed. No code has to change for this, so please just correct the license entries that we track.

**TypeScript owners.** The core package `@anthropic-ai/sdk` goes to 1.0.0. Five platform packages move from MIT to Apache 2.0 when they reach their own 1.0.0: `@anthropic-ai/aws-sdk`, `@anthropic-ai/bedrock-sdk`, `@anthropic-ai/foundry-sdk`, `@anthropic-ai/google-cloud-sdk`, and `@anthropic-ai/vertex-sdk`. Upgrade them together with the core package. One left below v1 makes the package manager install a second, older copy of `@anthropic-ai/sdk`.

**C# owners.** `Anthropic` goes to 13.0.0. The license of `Anthropic.Aws`, `Anthropic.Bedrock`, `Anthropic.Foundry`, `Anthropic.GoogleCloud`, `Anthropic.Mcp`, and `Anthropic.Vertex` turns from MIT to Apache 2.0 at each package's 1.0.0 release. Those 1.0.0 releases need `Anthropic` 13.0.0, so move them in the same upgrade.

**Ruby owners.** Your item does touch code. Two constants are missing from the Ruby SDK version for `2026-10-21`:

```ruby
Anthropic::BedrockClient::DEFAULT_VERSION
Anthropic::VertexClient::DEFAULT_VERSION
```

Search your repositories for `DEFAULT_VERSION` and remove each reference to these two constants as part of the upgrade.